Swapping a new model ID into a Claude Platform request and leaving everything else alone can produce errors, and the newer model may default to a different effort level or think more or less at the same level. (Effort controls how much a model thinks, calls tools, and verifies its own work.) The safeguard is to test the upgrade before switching: check data retention requirements, follow the model's migration guide, run a prompt audit against it, try several effort levels, and finish by comparing score and cost per completed task with the current model.